**Finance wants a forecast of input tokens for multi-turn chats with thinking enabled. Can I use one formula for every Claude model?**

One formula won't do, because Claude models differ in which thinking blocks from previous turns they keep in the context. Find out what each model you use keeps, then apply the Claude API's billing rules. A block that stays counts as input at the length of the full thinking, not of its summary. A block that the API strips or drops isn't billed.

As a reference point, suppose Claude Opus 5.5 gets a 2,000-token prompt, thinks for 3,000 tokens, and writes a 500-token answer. On the next turn, the 3,000 thinking tokens return as input, together with the prompt and the answer.